**Q: Did the backend verification fix in riv2025-long-horizon-coding-agent-demo actually work? Numbers, please.**

The CLAUDE.md in Anthropic's archived repository marked it a success. The issue #22 agent run had 54 of 54 tests passing: 3 shared, 7 infrastructure, 6 backend and 38 frontend. By verification method, 18 tests used backend-verify.cjs, the script added so that tests could be verified through shell commands instead of screenshots, and 36 used Playwright variants. The file also reported the build order as correct, going shared, infra, backend, frontend. For comparison, the earlier issue #17 run produced 220 tests, all of them frontend-only, with none for shared, infrastructure or backend code.